Selecting the venv kernel is one of the development gotchas covered in skills/CLAUDE.md, the Claude Code guide for the Skills Cookbook in the anthropics/claude-cookbooks repository. The guide warns that the wrong Python interpreter gives the notebooks the wrong dependencies, so the kernel belonging to the project's virtual environment, named venv, should always be chosen. VSCode users press Cmd+Shift+P, run "Python: Select Interpreter" and pick venv. Jupyter users open the Kernel menu, choose Change Kernel and pick venv.